The hiring-review skill in Anthropic's employment-legal plugin (anthropics/claude-for-legal) gives Claude a flat prohibition: "Never recommend adding at-will language to a non-US offer letter." At-will language says either party can terminate without cause or notice. The skill offers three reasons for the rule. Outside the US the language is legally meaningless, it can conflict with mandatory statutory terms, and it signals to the employee's lawyer that the employer didn't understand the jurisdiction.